# Worked example: the connection check passed, but the channel gets 403

An admin deploys the sample gateway for Claude Tag's federated agent access and keeps its default behavior, which accepts only the subjects listed in its configuration. A subject is the part of Claude's token that identifies the agent. She lists the **Control subject**, runs the connection check in the console, and sees it pass. In a new thread in a Slack channel, Claude's requests to the gateway come back with 403.

**Why the check gave no warning.** The **Control subject** is a reserved agent, not a channel's agent. A rule that accepts only specific agents passes the check by listing it, while still rejecting every real agent that is unlisted.

**Finding the subject.** She opens the channel's **Advanced** tab to copy its subject. Had the tab shown none, or shown one that her rule already listed, the next source would be the verified subject of each rejected request. The sample gateway logs that value for every agent it rejects. A logged subject may belong to an agent shared by several channels.

**Checking it before use.** The copied value ends in `/agent/cagt_...`. She confirms that it starts with her organization's **Subject prefix**, `wimse://identity.anthropic.com/org/<your organization ID>/agent/`. A subject that fails this test must not be added, and any such subject already on the list must be removed.

**Final list.** The gateway's configuration now holds the channel agent's full subject, and it keeps the **Control subject** with no access so that the connection check still passes.